**The receiver's own error text is missing**

Sofia's trace receiver returns a detailed JSON explanation whenever it rejects a request. After a failed trial delivery from Anthropic she looks for that explanation in the reply and finds only `HTTP error (status 403)`.

This is how the Claude API's telemetry destination test works. When `POST /v1/organizations/telemetry_destinations/{destination_id}/test` reports `result.type` as `failure`, the `error` message describes the cause and includes the HTTP status code if the destination returned one. It never contains:

- the destination's response body,
- any header value,
- a network address,
- TLS details.

A TLS problem, for example, is reported with a message such as `TLS failure`, with no TLS details added. Since the API does not relay her receiver's explanation, Sofia has to look for it on her own side, around the time that the span named `anthropic.test` was sent.